**Q: Do I need to bring my own documents just to try the Claude Cookbook's LlamaIndex RAG example, or is there sample text?**

Sample text is part of the example. The Python notebook "RAG pipeline with LlamaIndex" (published March 1, 2024), which uses Claude Opus 5.5 as its LLM, fetches a Paul Graham essay from the run-llama/llama_index repository on GitHub. It creates a folder and downloads the file with `wget`:

```python
!mkdir -p 'data/paul_graham/'
!wget 'https://raw.githubusercontent.com/run-llama/llama_index/main/docs/examples/data/paul_graham/paul_graham_essay.txt' -O 'data/paul_graham/paul_graham_essay.txt'
```

The essay is saved as `data/paul_graham/paul_graham_essay.txt`. In the run recorded in the notebook, dated March 8, 2024, the download was a plain text file of 75,042 bytes.